**My understanding is that Anthropic's product-management plugin only works with the servers set up in its `.mcp.json`. Is that right?**

No. The plugin's CONNECTORS.md, in the anthropics/knowledge-work-plugins repository, calls plugins tool-agnostic. They describe their workflows in terms of categories, such as project tracker, design or product analytics, instead of tying them to specific products. The `.mcp.json` file does pre-configure particular MCP servers, but those are not the only ones allowed: according to CONNECTORS.md, any MCP server in the same category works. If your team's design tool differs from the one that `.mcp.json` sets up, a server for your own design tool can fill that category.